A tutoring company runs a separate Claude project for each subject it teaches. Every month, its backend developer copies spending figures into a spreadsheet and guesses how much math, chemistry and history each consumed.

The Usage and Cost Analytics API on Claude Platform can produce that split directly, because it reports usage and cost by project and by project tag. A project tag is a key and value, such as `cost_code` and `CC-4410`, that a report can group or filter on. The feature is in beta, under this beta header:

```
analytics-usage-cost-2026-08-24
```

The developer doesn't need one vocabulary for usage and another for spending. The usage endpoint and the cost endpoint both take the same project and project tag parameters for grouping and filtering. For example, `group_by[]=claude_project_id` gives one row for each project on either endpoint.